**When a Claude API call fails during my eval, I record a score of zero for that case. The app produced nothing, so that seems fair, right?**

No, an API error belongs in the row's status and not in its grade. The eval runner for a Claude app should record the failed call as `status: error`, not as `grade: 0`. A zero grade says that the app answered and the answer was bad, whereas an API error means that there was no answer to grade. Recording it as zero lowers the score for a reason unrelated to output quality.

Verify the behavior instead of assuming it: before the full run, deliberately induce an API error and read the row that the runner writes. It should show `status: error`.